**Debugging a race in my head: does the Claude tool runner add tool results before or after the code in my `for` loop executes?**

After. Every iteration of the SDK tool runner (beta) follows the same order:

1. It sends its current state to the Messages API.
2. It yields the response message to you.
3. Your loop body runs, and may read the message or modify the runner's state.
4. It checks whether you changed the message history.

Step 4 has three outcomes. With history untouched and tool calls present, the runner appends the assistant message and the tool results, then continues. With history untouched and no tool calls, the loop exits. With history modified, the runner skips its automatic append and uses your state exactly as you left it.